**Creating and updating Linear issues through GraphQL**

*Q: What's the minimum I need to file a Linear issue by API? Also, can I do many at once?*

The `issueCreate(input)` mutation requires two fields, `teamId` and `title`. According to the linear-api skill's reference in anthropics/claude-tag-plugins, it also accepts `description`, `priority`, `stateId`, `assigneeId`, `labelIds`, `projectId`, `cycleId`, `parentId`, `estimate`, `dueDate`, `subscriberIds` and `sortOrder`. Editing an existing issue uses `issueUpdate(id, input)`, whose input can be any subset of those fields. Bulk work has its own pair of mutations, one for creating and one for updating:

```
issueBatchCreate(input: {issues: [...]})
issueBatchUpdate(ids, input)
```